**Why do my Managed Agents custom tools suddenly show `always_allow`? I never set that.**

That value now appears in Claude Managed Agents API responses for any custom tool that has no permission policy. It arrived on December 9, 2026, together with permission policies for custom tools, the settings that control how each tool call is approved.

Because the responses changed, update the `ant` CLI before the next time you run `ant apply`. If you want a tool's calls reviewed, give it a policy: `auto` has the server check each call, and `always_ask` lets you approve each one yourself. Your application should then run only the allowed calls.